A passing tool-call test is the signal to retire the credentials you used while replacing a setup-created certificate authority (CA) on a Claude Enterprise MCP tunnel. Until then, keep the setup token. You may have obtained more than one during the replacement, and each needs revoking by an Owner under **Setup tokens** unless that has already happened. On Helm, the token was also placed in the cluster, so remove any Secret named `tunnel-setup`.